# Briefing: what builders received on May 22, 2025

Anthropic shipped four beta features for the Claude API on May 22, 2025, along with one SDK milestone. Each feature addressed a different gap in an agent, meaning an application in which Claude calls tools to complete a task.

**Reasoning in the middle of a task.** Interleaved thinking let Claude think in between tool calls. A request turned it on with the beta header `interleaved-thinking-2025-05-14`. The date inside that string is May 14, eight days before the launch, so the value cannot be derived from the launch date.

**Files that requests can point to.** The Files API let a developer upload a file and then reference it in two places: the Messages API and the code execution tool.

**Running code.** The code execution tool let Claude run Python in a secure, sandboxed environment. That first version was Python-only. On September 2, 2025, v2 of the tool launched in beta and replaced it with Bash command execution and direct file manipulation, including writing code in other languages.

**External servers.** The MCP connector let developers connect to remote MCP (Model Context Protocol) servers directly from the Messages API.

**Client libraries.** The Go SDK left beta for its first stable release that day, after moving from alpha to beta on March 31, 2025. The Ruby SDK had reached its first stable release one day earlier, on May 21, following a beta launch on April 9. The Java SDK had been stable since March 31.